Rafael writes automation for a chain of hardware stores. He needs to change one install rule for an add-on in their Anthropic organization and drop another, but he keeps reaching for the add-on's ID as the first argument.

In the Anthropic TypeScript SDK, a plugin installation setting is addressed by its target, the value that fills `{target}` at the end of /v1/organizations/plugins/{plugin_id}/installation_settings/{target}. `update` sends POST to that path and returns a `PluginInstallationSetting`. `remove` sends DELETE to the same path and returns a `DeletedPluginInstallationSetting`.

```ts
await client.organization.plugins.installationSettings.update(target, { ...params });
await client.organization.plugins.installationSettings.remove(target, { ...params });
```

Rafael passes the target first and the params object second on the SDK client `client`. The deleting method is named `remove` on this resource, not `delete`.